**Surely the Activity Feed labels it when a connector gets blocked from requests? I'd like to separate blocks from ordinary denials.**

There's no such label on `admin_connector_request_resolved`: the activity doesn't say whether a block was set or removed. Setting a block records a `decision` of `dismissed`, the same value that a denial records. Removing a block on its own records `approved` with a `resolved_count` of `0`. To see which connectors are blocked, read `GET /v1/organizations/connector_request_blocks` in the Connectors API, sending `anthropic-beta: ce-connectors-2026-09-16`. That API is in beta for Claude Enterprise organizations, and organizations with HIPAA readiness enabled can't use it.